**I assumed a Managed Agents session that pauses on its budget always leaves a final message saying how far it got. Mine has none, and my code crashed on `messages[-1]`. Is that a bug?**

No. An agent deep in research may not have written any `agent.message` when the cap fires and the session stops with `budget_reached`, so treat the message as optional. The `agent.tool_use` events in the event log show the tool calls it made. In the Claude Cookbook budget example, the paused session had 11 tool calls and no message.

This Python SDK code uses the `managed-agents-2026-04-01` beta, with `session` being the paused session:

```python
import anthropic

client = anthropic.Anthropic()
BETAS = ["managed-agents-2026-04-01"]

events = list(client.beta.sessions.events.list(session.id, limit=1000, betas=BETAS))
tool_calls = [ev for ev in events if ev.type == "agent.tool_use"]
messages = [ev for ev in events if ev.type == "agent.message"]
print(f"tool calls before the cap: {len(tool_calls)}")
if messages:
    print("".join(b.text for b in messages[-1].content if b.type == "text"))
```